**Q: What does `[verify-pinpoint]` mean, and how seriously should I take it on an EU AI Act article number?**

Treat it as the highest-risk tier. In the use-case-triage skill of Anthropic's ai-governance-legal plugin (claude-for-legal repository), `[verify-pinpoint]` marks pinpoint citations drawn from the model's own knowledge: specific article numbers, annex references, subsection letters and paragraph numbers. The skill says these carry the highest fabrication risk and should always be verified against a primary source.

The EU AI Act gets a specific warning. The skill notes that the Act's article numbers in particular shifted during consolidation, so every pinpoint cite to the Act should be verified against the Official Journal text before you rely on it.